**Q:** Clocks, sleeps and logged durations in anthropic-sdk-rust: what do I use?

**A:** For hand-written code in Anthropic's Rust SDK, the repository's CLAUDE.md gives a fixed origin for each. Time comes from `crate::time`, which also works on wasm. Waits come from the client's `AsyncSleep`. When you log, the event names one of the targets in `src/lib.md`. A duration in a log event is a number, and it goes in a field whose name ends in `_ms`.